**Q: What does `/claude-api build-eval` do, and why would it come up during latency work?**

It builds an eval for a project that has none:

```
/claude-api build-eval
```

An eval is the check that shows whether answer quality held after a change. Latency work on a Claude API application depends on one, because no speedup can be assumed to leave answers unchanged, caching and streaming included. A change is called a win only when the eval shows that quality held and a measurement shows that the wait fell on your workload. Without an eval, changes remain proposals, and any timings you collect should carry the label "quality not checked".